**Q: I read that Cmd+N starts a new Claude conversation in VS Code, but it doesn't for me. Also, is there an undo for closing a Claude tab?**

The new-conversation shortcut is opt-in. The Claude Code VS Code extension uses Cmd/Ctrl+N to start a new conversation once you turn on `claudeCode.enableNewConversationShortcut`, which defaults to `false`.

Reopening a tab works out of the box. `claudeCode.enableReopenClosedSessionShortcut` defaults to `true`, and with it on, Cmd/Ctrl+Shift+T reopens the most recently closed Claude session tab. Search VS Code's settings for either full name to switch the corresponding shortcut on or off.